A backend developer, Rosa, needs a model name for the AWS configuration of her forked coding agent. The container setup file has one, and she is about to copy it.

That value is the wrong one to reuse. According to LEARNINGS.md in Anthropic's archived riv2025-long-horizon-coding-agent-demo repository, the ID in `docker-compose.yml` was in a non-Bedrock format with no `us.` prefix, and that format is not valid for Bedrock cross-region inference profiles. With its ending masked, the document shows it as:

```
claude-opus-4-5-XXXXXXXX
```

The `Makefile` `DEFAULT_MODEL` and the `bedrock_entrypoint.py` fallback carried the prefix and named a different version:

```
us.anthropic.claude-opus-4-6-v1
```

LEARNINGS.md says the `Makefile` value should be canonical and that `docker-compose.yml` should be updated to match it, so Rosa takes the ID from the `Makefile`.